**Decision guide: choosing a skill for a Microsoft Clarity question**

Clarity Insights Skills - Automations.app is a Claude marketplace plugin of Agent Skills for Microsoft Clarity. Three situations below are matched to skills by what the plugin's listing says each one does.

**The question is about how people read an article.** Choose `clarity-content-insight-depth`. Its input is aggregate Content Insights from Clarity, and it interprets reading metrics for articles and content, headline abandonment and browsing patterns. The goal given for it is better educational or editorial pages.

**The question is about what people clicked or tapped.** Here the match is `clarity-element-area-disambiguation`, which interprets Clarity's element-based click maps versus its area maps. It is meant for four concerns:

- tap-target hierarchy
- nonlink clicks, meaning clicks on things that are not links
- overlapping components
- competing CTAs (calls to action)

**The question is whether a change in a trend comes from the design at all.** Turn to `clarity-consent-coverage-discontinuity`. When an aggregate behavior trend in Clarity changes, this skill identifies whether the plausible explanation is a break in consent, masking, tracking or retention instead of a change in user experience (UX). Prescribing privacy-preserving measurement is also part of its description.

The first two skills interpret behavior on pages, one through reading data and one through click and area maps. The third asks whether an observed change in aggregate behavior plausibly reflects a measurement discontinuity.